**Q: We had `subagents` disabled on a Claude Managed Agents agent. After a cleanup script nulled the field, it shows as enabled. Bug?**

That's the expected result. On a `multiagent_20261001` agent, `null` in an update means "use the default", and the default for `subagents` (delegating to other agents) is enabled. The `workflows` setting, which controls dynamic workflows, follows the same rule, so nulling it turns it on too. To switch either one off, send the disabled form:

```json
{
  "multiagent": {
    "type": "multiagent_20261001",
    "subagents": { "type": "disabled" }
  }
}
```

Once disabled, the setting remains off until a later update enables it, and a `null` counts as such an update. Have the script omit the field instead, which keeps the stored value. Managed Agents is in beta, and this type isn't on Amazon Bedrock.